A product engineer has finished her notebook except for the ending, which is currently one sentence saying what was shown. The cookbook-audit style guide in the anthropics/claude-cookbooks repository asks for more. A conclusion should map back to the learning objectives and direct readers to other readings, links or ideas to pursue. The guide's good example recaps what was covered in a bulleted list, then suggests next steps for real projects, such as considering "the performance characteristics of this problem at scale". Its bad example is a single line: "We've demonstrated how the Claude Code SDK enables you to build sophisticated multi-agent systems". The guide faults that line for putting less emphasis on how readers can apply what they learned to their specific context. She replaces her sentence with a recap tied to her objectives and a short list of next steps.